An engineer merges several pull requests with Claude Code's help, yet her record shows fewer pull requests than that, no commits, and no added or removed lines. If her organization uses customer-managed encryption keys, this record is no evidence that Claude Code went unused, because Anthropic leaves certain details out of analytics to protect that organization's data. The affected fields in Claude Enterprise Analytics API user activity sit in `claude_code_metrics.core_metrics`: `lines_of_code` and `commit_count` can read zero, while `pull_request_count` can be too low. None of the three is a valid gauge of Claude Code or Cowork use there.